To stop typing the same prompt every day, a Claude Cowork user can have the work run on its own as a scheduled task. Asking Claude in conversation creates one, and so does adding a new entry under **Scheduled** in the sidebar. Local files bring a requirement: Claude can reach a folder on the computer during the run only if that computer is on, awake, and has the Claude desktop app open.